Before any Security posture activity can flow from the Compliance API into a security information and event management (SIEM) system, the integration needs a credential that passes two tests. It has to cover the organization, and it has to hold one of two scopes: `read:compliance_activities` or `read:org_audit`. The credential travels in the `x-api-key` request header, next to an `anthropic-version` header set to `2026-10-21` in the example request. This credential is called a Compliance Access Key.